Swapping out the server API key was supposed to be a clean break, thought the developer at a coffee roaster. Yet the agent that plans the next day's roast batches kept running each evening on the roaster's self-hosted Claude Managed Agents server, still reading memory stores that belong to several staff members.

This is expected behavior. That job is a scheduled deployment, an agent run at set times, and it was created with the server API key. Runs of such a deployment have an administrator's access, and they continue after the key is replaced. Replacing the key doesn't stop them.

To end the runs, an administrator pauses or archives the deployment itself. By contrast, a deployment created with a person's sign-in runs with only the `user` role's default access.